**Choosing an identity provider for Workload Identity Federation on the Claude API**

Workload Identity Federation (WIF) lets a workload authenticate to the Claude API with a short-lived identity token that your own identity provider issues. The first decision is which provider will vouch for the workload, and the answer usually follows from what you already run.

*Your services have identities in Okta.* Okta service application identities can be federated to the Claude API with WIF, so Okta can serve as the token source.

*Your code runs in a self-managed Kubernetes cluster without SPIRE.* The cluster's native projected service account tokens can authenticate the workload to the Claude API through WIF.

*You operate a SPIFFE deployment.* SPIFFE is the CNCF standard for workload identity, and SPIRE is its open-source reference implementation. Anthropic federates with any SPIFFE implementation that emits OIDC-compatible JWT-SVIDs, which are signed JSON Web Tokens whose `sub` claim is the workload's SPIFFE ID. The SPIRE route applies wherever SPIRE Agent runs: Kubernetes pods, virtual machines and bare-metal hosts. Anthropic also requires the `iss` and `iat` claims, which the JWT-SVID spec does not mandate, so the implementation must be configured to populate both.

A Kubernetes team therefore has two routes to consider. With SPIRE in place, pods can present JWT-SVIDs, and the same approach extends to VMs and bare metal. Without SPIRE, projected service account tokens from the cluster fill the role of the identity token.